The marketing department's Claude costs look high this month, and Darnell, an Admin of the company's Claude Enterprise organization, can't tell whether the money is spread thinly over everyday use or piled up in a few places.

He can create a smart report for the marketing team. In a smart report, Claude reads a sample of transcripts in the chosen scope, groups them, and attaches spend to each group, with costs reported at list price. The section he needs is "Most expensive sessions," which lists where spend concentrates.

The time range can reach back up to 28 days. Smart reports must first be turned on in the organization's settings, since they are off by default, and each organization can run up to 10 per month at no charge. They support planning the investment in Claude and should not be used to evaluate individual performance.